**Summarizing a very long document or a stack of related ones**

Suppose a legal team holds several documents for one client, or one contract that runs very long, and wants a single summary from Claude. One workable pattern takes three moves: break the text into chunks, get a separate summary of every chunk, and merge those partial summaries into a coherent whole. The Claude Cookbook guide "Summarization with Claude", dated August 7, 2024, demonstrates this chunk-then-combine pattern on sublease agreements and calls it meta-summarization.